David James Clarke IV, CEO of Praxis AI, said his company had seen "up to 70% time savings for faculty." Praxis builds Claude-powered digital twins of professors, which act as virtual teaching assistants for college students. Clarke's explanation, quoted in Anthropic's case study, was that the AI takes on repetitive queries, which leaves professors free to concentrate on high-value interactions with students.